**Our company already has internal APIs, a couple of databases and a shared filesystem. We'd like staff to ask for things in plain English. Where does Claude tool use fit in?**

Tool use is the connecting piece between a natural-language request and the system that fulfills it. Databases, internal APIs and filesystems are exactly the kinds of existing systems it is meant to reach. In the Claude API, you describe the available operations and the shape of their inputs and outputs, and Claude decides from the conversation when and how to call them. For tools you define, your application runs the operation against your system and returns the output. Claude sees only the schema and the result, never your implementation.